**Test plan: five cases for a Claude Managed Agents event consumer**

This plan covers a service that reads a Claude Managed Agents session's event stream and keeps a local view of the session. Every case feeds recorded events to the consumer and checks the outcome.

**Case 1: partial update.** Feed a `session.updated` event. The platform emits it when an update changes at least one session field, and it includes only the changed fields. Expect the consumer to merge them into its stored copy. Fields absent from the event must keep their earlier values.

**Case 2: thinking without content.** Feed `agent.thinking`, then `agent.message`. The first is a progress signal that holds no thinking content, so expect an activity indicator and no attempt to render reasoning. The transcript text must come from `agent.message`.

**Case 3: own message returns.** Send a `user.message`, then feed its echo. The stream repeats this event type, along with `user.interrupt`, `user.tool_confirmation`, `user.tool_result`, `user.custom_tool_result` and `user.define_outcome`. Expect one transcript entry and not two. Add two variants in which no echo ever comes: a `user.tool_confirmation` whose call closed first, and a `user.interrupt` sent during a budget pause. The consumer must not block on either.

**Case 4: custom tool gate.** Feed `agent.custom_tool_use`. Assert that the consumer consults `evaluated_permission` on that event before it executes anything, since the field determines whether to run the call and send `user.custom_tool_result`.

**Case 5: two endings.** Replay one session that completed and one that ended in error. Both produce `session.status_terminated`. Expect both to be marked permanently unusable, and expect the consumer not to label the completed one as failed merely because the event arrived.